**Browser and desktop agents in the Anthropic SDKs**

Many applications offer no programmatic interface: the only way in is a webpage or a window on a screen. The browser and computer toolsets in the Anthropic Python and TypeScript SDKs exist for this case. They let a developer build an agent that does its work inside a web browser or on a desktop. Both toolset classes are in beta.

The two toolsets correspond to two Claude tools. With the browser use tool, Claude navigates to webpages, reads them, and interacts with them. With the computer use tool, Claude is given screenshots of a desktop and acts with the mouse and keyboard.

Responsibility is split between the developer and the SDK. The developer provides the browser or desktop, together with a *driver*, the component that operates it. The SDK sits between Claude and that driver and does three jobs for the calls Claude makes:

1. It runs whatever checks the developer has configured.
2. It forwards each call that passes those checks to the driver.
3. It builds the `tool_result` from what the driver returns.

The repeated cycle of asking Claude, executing its tool calls, and sending results back is called the agentic loop. The SDK's tool runner can run that loop, so the developer does not have to write it. An agent built this way therefore has a developer-supplied half (the driver and the environment it controls) and an SDK-supplied half (the checks, the construction of results, and optionally the loop).